# Sorting the Claude Haiku 5.5 upgrade into "must fix" and "comes free"

A team lead planning a move from Claude Haiku 4.5 to Claude Haiku 5.5 on the Claude API can split the backlog in two: changes that break working code, and improvements that arrive without an edit.

## Must fix before switching

Exactly five changes are classed as breaking. Each deserves its own ticket.

1. Manual extended thinking, the mode that sets `budget_tokens`, is answered with an error.
2. Sampling parameters (`temperature`, `top_p`, `top_k`) can trigger an error.
3. Prefill, meaning a partly written assistant message supplied by the caller, returns an error.
4. The `computer_20250124` tool returns an error.
5. Editing earlier turns of a conversation invalidates the thinking blocks that the model returned.

The fourth ticket depends on the platform. The replacement tool is `computer_toolset_20260801`. Teams calling Claude Haiku 5.5 through Amazon Bedrock have a second option, because `computer_20251124` also works there.

## Arrives with no code change

- **A bigger context window.** Claude Haiku 5.5 holds 1M tokens where Claude Haiku 4.5 held 200k. Nothing has to be changed, but long prompts are charged at higher prices under long context pricing, so the budget owner should hear about it.
- **The browser use tool.** It is new on Claude Haiku 5.5 and asks nothing of existing integrations.
- **Caching for short prompts.** The shortest prompt that can be cached drops from 4,096 tokens to 512. A prompt between those two lengths that already sets `cache_control` starts being cached on Claude Haiku 5.5.

Items in the second list need no engineering tickets.